**What a stored file costs and what bounds it**

Budgeting for the Claude Files API starts by separating the handling of a file from the use of its content. Handling is free: Anthropic doesn't charge for uploading, downloading, listing, reading metadata or deleting. Use has a price. When a Messages request draws on a file's content, that content is billed as input tokens.

The point of use is a content block. A Messages API request names an upload by putting its `file_id` in a `document`, `image` or `container_upload` block, and the Files API is available on every Claude model. The block has to suit the file: an image file placed in a `document` block produces a 400 error.

Free operations are still bounded, in both volume and pace.

| Bound | Value | Result of crossing it |
| --- | --- | --- |
| One file | 500 MB | 413 |
| Organization's total storage | 1 TB | 400 |
| File used in a request | the context window | 400 |

The third row is independent of the first. A plain text file of 500 MB is within the per-file maximum, yet it exceeds the context window when referenced in a `/v1/messages` request.

Pace is capped at approximately 500 file-related API calls per minute. Consider a cleanup job that deletes 1,500 stale files with one call each: it adds nothing to the bill, but it needs about three minutes at that rate. A workload that can't fit within the limit can ask Anthropic sales (sales@anthropic.com) for a higher one.